**Where did the separate Chat and Cowork areas go? My company's Claude Desktop just shows Home and Code.**

They were merged. Claude Desktop v1.26832.0 (2026-08-06) made the combined Chat and Cowork home the default in third-party (3P) deployments. In that layout, the sidebar shows Home alongside Code, and Home lists your chats and your tasks together. To begin something, use the "New" button, which starts either a chat or a task from one composer. Look under Home for both kinds of conversation, and use Code in the sidebar for Claude Code sessions.